**Limiting a cost report to one product surface**

The Claude API's legacy Get Cost Over Time report (Claude Enterprise plan, `read:analytics` key) covers every product surface unless told otherwise, and `group_by[]=product` shows each one separately. Ten surface values can be selected: `claude_code`, `cowork`, `chat`, `chat_cowork_unified`, `claude_design`, `claude_in_chrome`, `claude_meetings`, `office_agent`, `science` and `claude-tag`. The last one is hyphenated, unlike the other multi-word values, which use underscores. These values go in the `products[]` filter.

```
GET /v1/organizations/analytics/cost_report?starting_at=2026-03-01T00:00:00Z&products[]=claude_code
```